# Four situations: is a new Developer API key the answer?

A Developer API key is a secret, created in the Claude Console, that lets code call Claude through the Claude API. Creating one solves some of the following problems and not others.

**A script has to manage the organization.** A Developer API key is the wrong kind. Claude Platform has two kinds of API key, divided by purpose: the Developer API key calls Claude, and the Admin API key manages an organization. This script needs the Admin API key.

**An application uses Claude through a cloud platform.** Creating a key in the Claude Console doesn't apply. Those steps are for the Claude API, and the application's developers should follow the authentication steps of the cloud platform they use.

**A team calling the Claude API would prefer not to hold a key.** A key may be unnecessary. Some Claude Platform authentication methods work without one, so the team can compare those methods before creating a credential.

**A developer created a key last week and never saved the value.** Here a new key is the answer. The Claude Console reveals the full key a single time, so the developer can't return to read it again. They should create a replacement, copy it while it is on screen, and put it somewhere safe, such as a secrets manager.

Of the four situations, only the last one clearly ends with a new Developer API key.